**Block changes and devices with a blocked account**

Changes to the Enterprise Admin Console's **Block other accounts after a member signs in** switch or **Allowed organizations** list don't reach a device where a blocked account is signed in to Claude Desktop. The person needs to log out and sign in to the organization. Someone with no account in the organization signs out, quits Claude Desktop, and deletes `saved-org-lock.json` from the application data directory. The block returns if a user signs in to the organization there while the switch is on.